**`io.modelcontextprotocol/clientCapabilities` in a tool call from Claude**

`io.modelcontextprotocol/clientCapabilities` is the key in `params._meta` where a `tools/call` request of MCP revision 2026-07-28 can declare support for `upload`, `download`, both, or neither under the experimental files extension. This `_meta` value declares both:

```json
{
  "io.modelcontextprotocol/clientCapabilities": {
    "extensions": {
      "io.modelcontextprotocol/files": { "upload": {}, "download": {} }
    }
  }
}
```

A Claude connector's server reads the declaration on every call. A request of an older revision counts as declaring neither. A declaration whose `revision` field has an unknown value counts as not declaring the extension.